A software company runs a public help chatbot and an internal agent that edits billing records, using one key for both. The developer considers them safe because every session has a spending cap.

In Claude Managed Agents (beta), a budget caps spending and places no limit on what the agent does before reaching the cap. Keeping workloads with different trust levels apart calls for separate workspaces, so the chatbot goes in one and the billing agent in another.

Each workload should then be able to authenticate to its own workspace only. The preferred method, where it is possible, is a Workload Identity Federation rule enabled in that single workspace. Otherwise, use an API key scoped to that workspace. The scoping matters because a workload with access to several workspaces can act in any of them, which would put the billing workspace within the chatbot workload's reach.